**Our shop is half PHP and half C#. Last time I checked, Anthropic had no SDK for either, so I assume we're writing our own HTTP wrappers for the Claude API?**

That information is out of date, because Anthropic has launched SDKs for both languages. The PHP SDK arrived in beta on August 27, 2025, and its GitHub repository is `anthropics/anthropic-sdk-php`. The C# SDK followed, also in beta, on September 8, 2025, and lives at `anthropics/anthropic-sdk-csharp`. Each half of your team can start from the matching repository rather than building a Claude API client from scratch.